**Reading Claude's reply to a test DM in Slack**

"Your Claude admin has disabled sending direct messages to Claude." is the reply that a Slack member without a Claude account gets when **Allow direct messages** is off. The other two controls, the restriction toggle turned on and the workspace's enable or respond switch turned off, produce a prompt to connect a Claude account instead. Either reply comes with no charge to the organization. Admins use this test DM to confirm that Claude Tag has stopped answering unconnected members on the organization's bill.